**URL-encoding in claude.ai/code pre-fill links**

URL-encoding is required for each query parameter value in a claude.ai/code link that prefills a Claude Code cloud session. In this example the spaces in the prompt "Fix the login bug" are written as `%20`:

```text
https://claude.ai/code?prompt=Fix%20the%20login%20bug&repositories=acme/webapp
```

Opening it shows the new-session form with the `prompt` text in the input box and the `acme/webapp` repository already selected through `repositories`.